**Is it OK to pull out just the signature header and hand that to the SDK when verifying a Managed Agents webhook? I like passing minimal data around.**

Pass the headers through untouched instead. Every Managed Agents webhook delivery from Anthropic carries three headers: `webhook-id`, `webhook-timestamp` and `webhook-signature`. They should reach `client.beta.webhooks.unwrap()` unmodified, and in a Python Flask app the simplest route is to hand over the whole set:

```python
event = client.beta.webhooks.unwrap(
    request.get_data(as_text=True),
    headers=dict(request.headers),
)
```

Code that expects one `X-Webhook-Signature` header is built on the wrong assumption, since that single header is not the wire format for these webhooks. Let `unwrap()` do the verification and avoid writing your own check.